Reading which members an organization-owned Plugin is for takes a key with one of three scopes. `read:plugins` and `read:org_audit` work on an Admin API key. `read:compliance_org_data` works on a Compliance Access Key, with one condition: the Compliance API must be enabled, or that scope is not accepted. These are the credentials that a Claude Enterprise organization uses to call the Plugins API's List Plugin Installation Settings endpoint, `GET /v1/organizations/plugins/{plugin_id}/installation_settings`.